While tidying an old shell script, a developer at an architecture firm wonders which headers her marketplace check really needs. The script sends a beta header, and she would like to delete it along with everything else that looks optional.

The script calls Validate Plugin Marketplace Repository (`POST /v1/organizations/plugin_marketplaces/validate_repository`) in the Plugins API for Claude Enterprise organizations. On this endpoint the header `anthropic-beta: ce-plugins-2026-09-01` is accepted but not required, so she may keep it or drop it. The condition is that a request without that beta header must send `anthropic-version`. Removing both headers breaks that rule. Her trimmed request keeps the version header:

```bash
curl https://api.anthropic.com/v1/organizations/plugin_marketplaces/validate_repository \
    -H 'Content-Type: application/json' \
    -H 'anthropic-version: 2026-10-21' \
    -H "Authorization: Bearer $ANTHROPIC_API_KEY" \
    -d '{"repository_url": "https://github.com/example-org/example-marketplace"}'
```